Remove Workspace From Service Account, a Claude API DELETE endpoint, returns a JSON object with three fields on success (status 200):

```json
{
  "service_account_id": "service_account_id",
  "type": "service_account_workspace_member_deleted",
  "workspace_id": "workspace_id"
}
```

The ID values above are placeholders. In a real response, `service_account_id` is the tagged service account ID (`svac_...`) and `workspace_id` is the tagged workspace ID (`wrkspc_...`), each as named in the delete request. A 200 also comes back for the implicit default-workspace membership, which persists.